**Case study: a documentation assistant that answers well but slowly**

A team runs a Claude API assistant on Claude Opus 5.5 at `medium`, that model's default effort level. Users rate the answers highly, yet they complain about the wait, and the monthly bill is above plan. One engineer wants to change models and another wants to change a setting.

The two proposals act at different scopes. Effort moves the balance of intelligence, latency and cost inside one model. Model choice looks outward, weighing options across the whole Claude family.

The team tries effort first, because costs are too high while quality is fine, and because it keeps Claude Opus 5.5 in place. Less effort brings latency and cost down and gives up some intelligence. An Anthropic coding benchmark run October 21 to 23, 2026 shows how large that exchange can be: Claude Opus 5.5 passed 72.1% of attempts at $4.78 USD each at `medium`, and 63.0% at $1.84 USD each at `low`. Those figures describe repository coding tasks, so the team measures its own questions.

In parallel, the second engineer prepares the model comparison. The Claude Platform guide "Choosing the right model" judges candidates on three criteria, and her table has a column for each:

| Criterion | What the team records |
| --- | --- |
| Capability | Share of test questions answered correctly |
| Speed | Time until the user has an answer |
| Cost | Dollars per completed task |

For the last column she takes token rates from the Pricing page of the Claude Platform documentation, which lists current per-token prices for every Claude model. She then converts them to cost per completed task, since models should be compared on that basis and not per token.